**Q: My Claude Code self-hosted runner quits at startup with `(HTTP 407)` and mentions the Agent Proxy. The error suggests opting out. Should I just do that?**

Work through the checks before opting out. Update every copy of the self-hosted Agent Proxy. Confirm that the secret the runner starts with is current. Then confirm that the Agent Proxy key is for the same environment. If the runner still exits with `(HTTP 407)`, contact your Anthropic account team. Before following the error's suggestion, weigh what direct registration costs: the runner needs direct access to the Anthropic API, sessions can reach that API without the proxy while the access is open, and they hold tokens that also work without the proxy.